**Keys in `params._meta` of an MCP `tools/call` request**

`params._meta` is the metadata object of a Model Context Protocol (MCP) `tools/call` request, the message that executes a tool. In an example request for version 2026-07-28 it has three keys, all prefixed with `io.modelcontextprotocol/`. `protocolVersion` gives the protocol version, `clientInfo` gives the client's name and version, and `clientCapabilities` lists the client's capabilities.

```json
"_meta": {
  "io.modelcontextprotocol/protocolVersion": "2026-07-28",
  "io.modelcontextprotocol/clientInfo": {
    "name": "example-client",
    "version": "1.0.0"
  },
  "io.modelcontextprotocol/clientCapabilities": { "elicitation": {} }
}
```